Sixteen minutes of silence ends a session on the Code tab of Claude Desktop on 3P. An administrator who wants Code sessions to wait longer for slow model output through a gateway therefore gains nothing on that tab by going past 900 seconds, even though the setting allows up to 1,800. The setting in question is the Stream idle timeout, whose key is `inferenceStreamIdleTimeoutSec` and which applies only to the Gateway provider.